After each shift, a brewery's monitoring service builds a fermentation summary as a Java `String`. The developer wants it on Claude Platform as a text file, and the current routine saves it to disk, reopens it, uploads it and then cleans up.

With the Anthropic Java SDK, the text can be uploaded straight from memory. Convert the string to bytes, wrap the bytes in a `ByteArrayInputStream`, and pass that stream to a `MultipartField`, the SDK class for file content. Give the field a file name and a content type:

```java
FileUploadParams params = FileUploadParams.builder()
    .file(
        MultipartField.<InputStream>builder()
            .value(new ByteArrayInputStream("content".getBytes()))
            .filename("document.txt")
            .contentType("text/plain")
            .build()
    )
    .build();

FileMetadata fileMetadata = client.files().upload(params);
```

For the brewery, the summary string replaces `"content"`, a name like `shift-summary.txt` replaces `document.txt`, and `text/plain` stays because the content is plain text.